`SELF_HOSTED_AGENT_PROXY_HOOK_MAX_PROCESSES` sets how many runs of the request hook can happen at once in Claude Code's self-hosted Agent Proxy. The request hook is the optional `request` executable that can block or answer requests before Anthropic checks them. Past that number of simultaneous runs, further requests wait. If no run ends within the timeout, the proxy answers 503, so a hook should be written to finish quickly.